**Q: After I imported an export into Claude Desktop on third-party (3P), I noticed a folder named `import-bundles`. Did the app make that, and what's inside?**

Yes, it is one of the app's folders. `import-bundles/` holds the unzipped copy of a Claude Desktop export that a user chose to import, so in your case it has the unpacked contents of the export you selected.

The folder sits in the application-data directory that Claude Desktop on 3P keeps separately from standard Claude Desktop. On macOS the full path is `~/Library/Application Support/Claude-3p/import-bundles/`, and on Linux it is `~/.config/Claude-3p/import-bundles/`. On Windows the application-data directory is normally `%LOCALAPPDATA%\Claude-3p\`.